A telecom's change-review bot posts lines such as "model set by…" and needs an identifier for whichever Slack channel or workspace supplied the value. Its author wonders which field to read and whether it might be empty.

Channel and workspace objects in the Claude Tag API (a beta, Claude Enterprise organizations only) carry `sources`, and each source has a `type`. Four types have an ID field, which is never `null`:

- `slack_channel`, the channel itself, uses `slack_channel_id`.
- `slack_parent_channel`, the parent that a code channel was started from, also uses `slack_channel_id`.
- `slack_workspace`, the workspace or settings stored on its Grid, uses `slack_workspace_id`.
- `slack_grid_channel`, the same channel under another Enterprise Grid workspace, uses `slack`, holding Slack's own `workspace_id` and `channel_id`.

```json
{"type": "slack_workspace", "slack_workspace_id": "slws_011CZkZnWa7xPc3uJfZe5LgT"}
```

The bot should branch on `type` before reading an ID.